`ZM_RTMS_CLIENT` and `ZM_RTMS_SECRET` are the two environment variables that hold app credentials in the `@zoom/rtms` SDK Quickstart, a document in the RTMS skill of the partner-built Zoom plugin for Claude. The first carries the client ID and the second carries the client secret. The quickstart places both in a `.env` file:

```bash
# .env
ZM_RTMS_CLIENT=your_client_id
ZM_RTMS_SECRET=your_client_secret
```